A developer building an internal translation pipeline for a publishing house is drawing up an inventory of settings, and one column asks where Anthropic staff access to data gets recorded. She also hopes to try that recording in a workspace and roll it back afterward.

On Claude Platform, the feature is Access Transparency, which records access by Anthropic personnel to the data that it covers. It can't be trialed and reverted, because once it is on, it stays on. That matters when adopting Enterprise Frontier Safeguards (EFS), which is in beta: turning on EFS for a workspace is one of the actions that activates Access Transparency there. To fill in the inventory column, she asks the company's Anthropic account team, who can say which organizations and workspaces have Access Transparency.